**Writing a response file after a Safety Case has closed**

*Q: In most ticket systems, a new reply reopens the ticket. If I upload a fresh `review-responses/<case_id>.json` for a case that's already closed, does it flip back to open?*

No. In Enterprise Frontier Safeguards (beta), a Safety Case, Anthropic's request that your team investigate a set of messages, stays closed once its `status.type` is `closed`. It doesn't reopen, and Anthropic ignores any response file written after it closes.

Corrections have to come earlier. Anthropic counts the first valid response that it reads, and you can't change it after that; until then, you can replace the file in your Case bucket. Because Anthropic reads on a schedule, review the `determination`, `policy_categories`, and any `verdicts` before you write the file.